By the fourth user message of a chat with Claude, most of the prompt has been sent before. The system prompt and every turn through the third user message can come from the cache, so the request only has to write two items: the assistant's third reply and the fourth user message. The cache breakpoint slides to the last cacheable block each time, with no `cache_control` marker for the developer to relocate. This read-old, write-new cycle is how automatic caching, set by a top-level `cache_control` field in the Messages API, treats a growing conversation.